**What does the Intuition Pumps skill say about experimental scale and about studying change over time versus single snapshots?**

Two of the seven key principles in the Intuition Pumps skill, part of Anthropic's bio-research plugin, address these points. "Systematic Over One-Off" holds that high-throughput and systematic approaches often reveal more than single observations. The skill says "often," so this is a tendency and not a guarantee. One of its examples is measuring kinetic parameters across an entire enzyme family instead of mutating one enzyme.

"Dynamic Over Static" starts from the statement that biological systems are dynamic. A project should therefore ask how it can capture a process instead of a snapshot.